**Q: Say a Zoom webhook comes in for a meeting my app never looked up. The Zoom plugin's meeting dashboard example just drops it, doesn't it?**

No, it keeps the event. The webhook handler in that example (partner-built/zoom-plugin in anthropics/knowledge-work-plugins) identifies the meeting with `String(payload.object.id)` and looks it up in its in-memory `meetings` Map. When the meeting wasn't pre-fetched through the Zoom REST API, the handler creates a minimal record:

```javascript
meeting = {
  id: meetingId,
  topic: payload.object.topic,
  participants: [],
  events: [],
  tracking_status: 'webhook_only'
};
meetings.set(meetingId, meeting);
```

The value `'webhook_only'` sets these records apart from meetings fetched through `GET /api/meetings/:meetingId`, which are marked `tracking_status: 'active'`.